**Amazon Bedrock or Google Cloud settings in the runner image**

Amazon Bedrock or Google Cloud settings placed in the managed settings file of a Claude Code self-hosted runner image need review before the runners are updated to v2.1.345 or later. Delete them from that file unless you want sessions to bill your cloud account; keep them only if that billing is intended. This step is part of preparing a fleet in self-hosted environments, which are in public beta on Team and Enterprise plans.